**Reviewing a research session afterwards**

To reread the conversation from a run of the Claude Agent SDK's Python research demo, open the human-readable file `transcript.txt`. To examine tool usage in structured form, open `tool_calls.jsonl` instead. The two sit side by side in a session folder under `logs/` whose name follows the pattern `session_YYYYMMDD_HHMMSS`. This logging layout belongs to the Multi-Agent Research System, the `research-agent` demo of the `anthropics/claude-agent-sdk-demos` repository.